Over a year, a consultant has collected dozens of reusable procedures for different clients. The ones he uses daily still start on their own, but a seldom-used invoicing procedure no longer does, though Claude can name it when asked.

These are Claude Code skills, and the behavior fits the skill listing: the names and descriptions that Claude Code loads into context so Claude knows what's available. The listing has a character budget that scales at 1% of the model's context window. It always contains every skill name. When it overflows, Claude Code drops descriptions starting with the skills invoked least, so the most-used skills keep their full text. A dropped description removes the keywords Claude needs to match a request.

He runs `/doctor` for an estimate of the listing's context cost and its biggest contributors.